**Am I right that the Send plugin for Claude is also aimed at people like teachers and real estate agents, not only business teams?**

Yes. Send, which publishes HTML created in Claude as a sharable link, has a Claude marketplace listing that covers both. Educators are pointed to handouts, study materials, quizzes, lesson plans and curricula. Real estate professionals can prepare representation contracts, purchase agreements, closing statements, deeds and leases. The listing names uses for two further groups as well. Agencies can develop graphics and layouts, company logos, slogans, advertising campaigns and press releases. Creators can write stories, articles, editorials, newsletters and blog entries, and maintain online help documentation.